**We want one file with everyone's voice from a Zoom Video SDK session on Windows. I figured the mixed audio callback is the one to use. Correct?**

That's the right choice. `onMixedAudioRawDataReceived(AudioRawData* data)` delivers the audio of all participants mixed together into a single stream, and the Zoom plugin's raw audio capture guide, from Anthropic's knowledge-work-plugins repository, describes it as best for recording an entire session. You override it in a class derived from `IZoomVideoSDKDelegate`:

```cpp
void onMixedAudioRawDataReceived(AudioRawData* data) override {
    // All participants mixed together
    // Best for recording entire session
}
```

Inside the callback, `data->GetBuffer()` and `data->GetBufferLen()` give you the PCM bytes to write to disk.